Gerald is a retired accountant learning Python, and the text in Claude Code's chat panel in VS Code strains his eyes. He has been leaning toward the monitor to read Claude's replies. He looked for a font option under the extension's name and couldn't find one.

The Claude Code chat panel takes its font from VS Code's chat font settings. Gerald opens settings with `Ctrl+,` on his Windows PC (`Cmd+,` on a Mac) and searches for `chat font`. The relevant settings are `chat.fontSize`, `chat.fontFamily`, `chat.editor.fontSize`, and `chat.editor.fontFamily`. For bigger conversation text, he raises `chat.fontSize`, which requires VS Code 1.104 or later.

These settings have one side effect: they also style VS Code's built-in chat. A font change Gerald makes for the Claude Code panel shows up in that chat as well.